The AI governance handoff in the privacy-legal use-case-triage skill (Anthropic's claude-for-legal repository) applies when an activity involves an AI system making or influencing decisions about individuals. Claude is told to say that an AI impact assessment is likely required in addition to a PIA (Privacy Impact Assessment) and to point the user to a command in another plugin for running it in parallel:

```
/ai-governance-legal:aia-generation [activity]
```

The skill's wording about the two assessments is "they're not substitutes."